To tell an owner whether a payroll run will clear, the chain reuses the cash forecast it produced at the start and adds the collections expected from overdue-invoice reminders, with no second forecast computed. The skill reporting that answer is `payroll-prep`, which takes the roster, pay period and earlier cash verdict. Its output lists each person on a run sheet, attaches each anomaly to the right person, and gives totals and the cash required on the pay date. This is Step 3 of plan-payroll in Anthropic's Small Business plugin.